A junior lawyer drafting a note for a department head has some approvals routed and others still pending. He is unsure where that status belongs and how to phrase it.

The stakeholder-summary skill in the commercial-legal plugin of Anthropic's claude-for-legal repository fixes both. A short escalation reconciliation block goes above the action checklist and below the "catch" paragraph, the one telling the stakeholder what could surprise them later. The template is:

```markdown
**Escalation status:** [M] of [N] escalation targets routed. The following have not been routed and require action:
- [Approver name] — [one line on the finding that named them]
- [Approver name] — [one line]
```

N is the number of approvers the contract review named, and M is the number of drafts produced by the `escalation-flagger` skill. Each unrouted approver gets one line on the finding that named them.